**Can tagging an email kick off an automated follow-up in the email-agent demo?**

Yes, and the demo in anthropics/claude-agent-sdk-demos includes an example. The TypeScript listener `workflow_router`, named "Workflow Automation Router", sets `event: "email_labeled"`, so its handler runs each time a label is added to an email. It then chooses a workflow according to the label:

```typescript
export async function handler(
  data: { email: Email, label: string },
  context: ListenerContext
): Promise<void> {
  if (data.label === "action-required") {
    await context.starEmail(data.email.messageId);
    await context.notify(`Action needed: ${data.email.subject}`, {
      priority: "high"
    });
  }
}
```

When the new label is exactly `"action-required"`, the listener stars the message through the `ListenerContext` and sends a high-priority notification containing the subject. The example has no branch for other labels, so they cause no action.